The confirmation list in the counter-notice gate of the takedown skill, from Anthropic's claude-for-legal ip-legal plugin, asks the user to affirm four points before a DMCA counter-notice leaves:

1. The material was removed in response to a §512 notice, not a terms-of-service (TOS) action.
2. There is a good-faith belief that the removal was a mistake or misidentification.
3. The user is prepared to be sued in federal court in the claimant's district, with budget, counsel and risk tolerance all set.
4. An attorney has reviewed the counter-notice before it is sent.